# How to ask Claude your first Google Drive question

The Google Drive connector lets Claude search your Drive, read the files it finds, and make changes such as creating a file. It is available on the Free, Pro, Max, Ultra, Team, and Enterprise plans. After you have connected your Google account, switch the connector on in the conversation where you want it.

1. Select **+** at the lower left of the message box.
2. Look for **Google Drive** under **Connectors** or **Plugins**, and turn it on.
3. Send a question that needs your files, or ask Claude to create a file.

These requests all suit the connector:

* Find the design brief for the onboarding project in my Drive and summarize the open decisions
* Read the Q3 budget spreadsheet and tell me which lines are over plan
* What files have I worked on in the last week?
* Create a file in my Drive with the summary you just wrote

A follow-up can stay in the same conversation, whether it concerns a different file or a detail in the one Claude just read.

The first three requests only search and read, and by default Claude does both without asking once the connector is connected. The fourth request changes your Drive. If you want to approve each change yourself, such as creating a file or sharing one that Claude created, check three settings before you ask: **Permission mode** in the message box, the connector's **Tool permissions**, and the approval mode of any scheduled task that uses Google Drive.

Editing is a separate job. To have Claude edit a Google Doc, Sheet, or Slides file, connect the Google Docs, Google Sheets, or Google Slides connector from the Connectors directory at claude.ai/customize/connectors.